When a job comes with no equity or no bonus, the matching paragraph is removed from the offer in full. Where equity exists, the letter describes shares or options valued at fair market value on the grant date, dependent on approval by the Board of Directors and the equity incentive plan's terms, vesting on a schedule such as "four years with a one-year cliff". Where a bonus exists, it gives a target amount or percentage of base salary that depends on company and individual performance. Both paragraphs belong to the offer letter template of job-post-builder, a skill in Anthropic's Small Business plugin.